"We have specific asks" is the message a counterparty gets from surgical redlines, small edits like a struck word, an inserted phrase or a restructured subclause, which are quicker to read, understand and accept. Swapping out an entire clause says something else: "we threw out your drafting." That approach is aggressive, makes the other side re-read everything in the clause, and throws away wording that was acceptable. This is the reasoning given by the nda-review skill in Anthropic's commercial-legal plugin for preferring small edits.